**Anthropic approved us to offer Enterprise Frontier Safeguards, so I assume that covers our product where users type whatever they want to Claude and get free-form answers. Correct?**

That assumption isn't safe. A product in which end users send open-ended prompts and get open-ended output is a "promptable" offering, and approval to offer Enterprise Frontier Safeguards (EFS) doesn't extend to promptable offerings for every company.

If you aren't certain that yours does, ask Anthropic before you start the one-time setup of terms, bucket and workspaces. The contact is your Anthropic account team, or the Anthropic sales team if you have no account team. Offering EFS to customers is in beta and is available under your agreement with Anthropic.